**Our handler for Claude Managed Agents webhooks has one generic lookup that passes `data.id` for every event type. That's still the recommended field, right?**

No, `data.id` is deprecated. Use the ID field named for the resource that the event concerns. A session event carries `data.session_id`, and a `vault_credential.refresh_failed` event carries `data.vault_credential_id`. That means picking the field inside each `data.type` branch instead of in one shared lookup.

With the Python SDK's beta methods, where `event` comes from `client.beta.webhooks.unwrap()` and `alert_oncall` is your own function:

```python
data = event.data
match data.type:
    case "session.status_idled":
        session = client.beta.sessions.retrieve(data.session_id)
    case "vault_credential.refresh_failed":
        alert_oncall(data.vault_credential_id)
```

The deprecation applies to the `id` nested in `data`. The envelope's top-level `id` is a different value, the event ID, which you keep using for deduplication.